Hobbyists upload close-ups of coins to an appraisal chat built on Claude Mythos 5.1, often dozens per session. The developer must decide how to keep those sessions affordable and is leaning toward dropping the oldest pictures.

Dropping them rewrites earlier turns. Mythos 5.1 has preserved thinking, where the Claude API checks each `thinking` block against the messages that preceded it, so removing a picture costs the reasoning after it. The preferred approach is to downscale at ingestion: shrink each photo once, before the first request that carries it, to a size at which keeping every image in the history is affordable. The downscaled version is then stored and resent unchanged.

Of the ways to manage images under preserved thinking, this ranks first because it is the only one that loses nothing: all images stay, and the thinking stays valid.